**`at capacity` during a Docker Compose MCP tunnel token switch**

`at capacity` is a log message that the second tunnel client can print while a Claude Enterprise MCP tunnel on Docker Compose switches connect tokens. The switch runs two clients for a short time, which requires the tunnel to be below its tunnel client limit. On seeing the message, remove the second client, whose container ID is in `NEW`, then follow the procedure "The tunnel is at capacity" before trying again.

```bash
docker rm -f "$NEW"
```